Every night a technical writer's script asks an agent to list the folders in a docs repository and read a few index files. The job is trivial, yet the token usage looks high for what it does.

The Claude Agent SDK has an `effort` option that controls how much reasoning Claude applies. For agents that only need to read files or list directories, setting `effort` to `"low"` reduces token usage and cost. That level gives minimal reasoning and fast responses.

She can set `effort` in the top-level `query()` options to cover the session. If the listing job is a subagent inside a larger agent, she can use the `effort` field on `AgentDefinition` to override the session level for that subagent alone. Not all models support the effort parameter, so she should check that hers does.